The Paperform plugin for Claude bundles one connector and seven skills. The connector, also named Paperform, connects to api.paperform.app. The seven skills are build-a-form, build-a-workflow, client-onboarding, document-to-form, event-registration-with-payment, send-for-signature and summarise-responses. Each skill covers a particular job, such as building a form, sending a document for e-signature or summarising submissions.